A university lab's instrument booking system has two IDs in its configuration, and a new developer wants to know which one shows up when somebody chooses **Continue with Claude** while adding the system's connector. After that click, Claude sends the browser to the connector's authorization endpoint:

```text
https://auth.example.com/authorize?response_type=code&client_id=CLAUDE_CLIENT_ID&...&idp_hint=claude
```

`CLAUDE_CLIENT_ID` stands for the client ID that the booking system's own server uses for Claude. In this request, Claude is the OAuth client asking for access to the person's account. The client ID of the OAuth app that the lab set up in the Claude Console is a different value and doesn't appear here. The parameter `idp_hint=claude` asks the server to sign the person in with Claude and skip the login form. Signing in with Claude is a beta service, and its endpoints and parameters can change.